**Once the slides are rendered to images, what defects does the anthropics/skills pptx skill look for, and is inspecting each slide on its own enough?**

Inspecting slides singly falls short. Anthropic's pptx skill says to compare slides of the same type with each other, which exposes titles at different heights or mismatched chart labels.

Its visual QA checklist also covers overlapping elements, citations or footers colliding with content above, gaps under 0.3", edge margins under 0.5", uneven gaps, misaligned columns, low-contrast text or icons, text boxes so narrow they wrap excessively, and leftover placeholders. It flags template decoration mispositioned after text replacement, as when a title wraps to two lines, and a word or number broken across lines, such as "26" on one line and "M" on the next.